Leila manages engineering at a tax software firm and must justify another sprint on the assistant that answers customer questions from help articles. Her director wants evidence that tuning a working first version pays off.

She can cite Anthropic's Claude Cookbook guide on Retrieval Augmented Generation (RAG), the approach in which Claude draws on a company's own documents. In the recorded run of that guide, published July 2, 2024, targeted improvements over a basic RAG pipeline raised end-to-end accuracy from 71% to 81%. Average Mean Reciprocal Rank (MRR) rose from 0.74 to 0.87. The advanced techniques in the guide are summary indexing and re-ranking with Claude, and the knowledge base was the Claude Documentation. Leila should state one caveat: the run used Claude 3 Haiku for generation and Claude 3.5 Sonnet as the judge, so absolute values will differ on current models.